**Unfamiliar names in an Expo project**

A junior engineer inherits a colleague's half-finished branch in a delivery company's Expo app. The notes mention wrapping the app's root and marking something as interactive, and he doesn't know where to turn for help finishing the setup.

The Expo plugin for Claude has a skill for this, named eas-observe. Its entry in the plugin's marketplace listing on claude.com says to use it "for anything related to EAS Observe", and it marks EAS Observe as a paid EAS service. The entry specifically includes adding the `expo-observe` package to an Expo project, and it names the pieces involved: the AppMetricsRoot/ObserveRoot HOC (higher-order component), markInteractive and ObserveInteractiveMarker.

If those identifiers appear in the branch, the unfinished work is an EAS Observe setup, and eas-observe is the skill in the Expo plugin whose description covers it.